# How to make a first call to the Compliance API List chats endpoint

List chats, `GET /v1/compliance/apps/chats`, is the Claude Compliance API endpoint that returns metadata about chats. These steps make one unfiltered request and identify what comes back.

**1. Send the request.** The basic form uses curl and passes the compliance API key as a Bearer token in the `Authorization` header:

```bash
curl https://api.anthropic.com/v1/compliance/apps/chats \
    -H 'anthropic-version: 2026-10-21' \
    -H "Authorization: Bearer $ANTHROPIC_COMPLIANCE_API_KEY"
```

The endpoint's headers are `anthropic-version`, set here to `2026-10-21`, and `x-api-key`, which is optional and is absent from this call.

**2. Look at the outer object.** It has four fields. `data` is the array of chat metadata objects. `has_more` is a boolean that says whether more records may exist beyond this result set. `first_id` and `last_id` are pagination cursors, each either a string or null.

**3. Note the order.** The entries in `data` run chronologically by the request's `order_by` key. This call sets none, so the default `created_at` applies. Chats that tie on the sort key are ordered by id.

**4. Read one chat.** Each entry has an `id` such as `claude_chat_abc123`, a `name`, the timestamps `created_at`, `updated_at` and `deleted_at`, then `href`, `model`, `organization_uuid`, `project_id` (a string or null), `tags` and `user`. A deprecated `organization_id` field completes the object.

**5. Follow the link.** The `href` value is the URL for viewing that chat in claude.ai, for instance `https://claude.ai/chat/abcdef01-2345-6789-abcd-ef0123456789`.